**A charting tool that wants to return pictures**

Wei connects Claude to an MCP (Model Context Protocol) server that draws sales charts. His Ruby app has made do with text descriptions of each chart, and it joins every piece of a tool result together as a string.

Images in MCP tool results fit this case. The Anthropic Ruby SDK added them in version 2.23.0 (2026-12-18). Wei turns them on by sending this beta header in place of earlier MCP beta headers:

```
mcp-client-2026-11-21
```

His string-joining code must change as well. In the beta types, the items of `mcp_tool_result` content became text or image blocks, so code that assumes text needs to check each item's type. Wei loops over the items, handles text blocks as before, and sends image blocks down a separate path.